**Review comments on a plan to tune an agent's search tool**

The illustrative plan under review proposes a hillclimb (rounds of analysis, change and re-scoring) for a Claude API agent. It reads: "Put the 30 lowest-scoring cases in train and the rest in test. To save money, iterate on a subset. Keep pass/fail grading. Start tomorrow."

**Comment 1, on the split.** Please draw it at random, stratified by `tags[0]` (each case's first tag), so that train and test come from one population. Baseline score should play no part. An analyzer fed only the worst cases sees nothing typical, and its fixes will serve the tail instead of the case set as a whole. It can still spend its attention on the failures that land in a random train slice.

**Comment 2, on the subset.** Trimming to the cases that discriminate between variants is a legitimate way to gain resolution while iterating, on one condition: the result is confirmed on the full set at the end. The plan has no such step. Note also that this lever comes after more reps and more cases in order of cost.

**Comment 3, on grading.** If reps and cases don't give enough resolution, a pairwise or continuous metric in place of the binary one is another lever to consider.

**Comment 4, on a missing step.** Nothing yet shows that the score depends on the search tool. Run once with the tool disabled and check that the score falls. Then enable it and check the transcripts to see that it engages.